A platform engineer at a logistics company has built an internal service that relays model requests for several teams. The developers now want Claude Code to send its traffic through that service, and she needs to know what request shape it has to accept.

Her service would act as an LLM gateway, a server between Claude Code and the upstream model provider. To work with Claude Code clients, a gateway must expose at least one of three API formats:

* Anthropic Messages, selected by `ANTHROPIC_BASE_URL`
* Amazon Bedrock InvokeModel, selected by `ANTHROPIC_BEDROCK_BASE_URL` with `CLAUDE_CODE_USE_BEDROCK=1`
* Google Cloud's Agent Platform rawPredict, selected by `ANTHROPIC_VERTEX_BASE_URL` with `CLAUDE_CODE_USE_VERTEX=1`

One format is enough. If her service currently speaks only a request format of its own design, she has to add one of these three before Claude Code can use it.